Getting from isolated AI wins to AI used across discovery, clinical and regulatory work takes three kinds of effort in Anthropic's life sciences playbook. An organization sets up centers of excellence that have cross-functional representation, runs upskilling programs (hackathons, mentorship and rotations are the examples given), and governs AI that can scale. The Enterprise AI Transformation Guide for Life Sciences covers these topics in its part titled "Scale impact."